A language tutoring service has one firewall entry for requests that Anthropic sends to its servers: `160.79.104.0/21`. Some requests get through, while others, from addresses beginning with `153.61`, are dropped.

Anthropic has a second outbound IPv4 range, meaning a second block of addresses from which it connects to your systems: `153.61.208.0/20`. That range contains two smaller ones:

```text
153.61.208.0/21
153.61.216.0/21
```

A rule for `160.79.104.0/21` alone covers neither of them, which explains the dropped requests. One rule for `153.61.208.0/20` covers both, so the tutoring team doesn't need separate entries for the two `/21` ranges. The fix is to keep the existing entry and add the `/20`, leaving these two ranges allowed for incoming traffic:

```text
160.79.104.0/21
153.61.208.0/20
```